**Getting Claude to propose work**

Claude can suggest work of its own, and not just react to stuck items, when it has a goal to aim at. That goal is a single outcome that can be measured, and a person is the one who chooses it. In Claude Tag, this goal for an ongoing job is called the channel's north star, and it goes into the message that also tells Claude what it owns.